**Q: How long a meeting does the prep doc plan for, and will it assign follow-ups to my staff?**

The `/pre-meeting` skill in Anthropic's Claude for Financial Advisors plugin proposes a 30-45 minute agenda with time boxes. It adds 3-5 talking points in plain English, focused on the portfolio or markets, along with likely client questions and suggested framing. Personal talking points are placed in the Relationship Signals section instead.

The Action Items section is a draft to confirm in the meeting. Where nobody has set an owner or due date, the entry reads "— confirm in meeting"; the skill tells Claude never to fill in a name or date that it assigned itself.